**Schema as data and schema as type: structured output in the `anthropic` Python SDK 1.x**

Structured output means asking Claude for a reply that follows a schema. Python code can describe that schema as data, in a JSON schema dict, or as a type, such as a Pydantic model. Version 1.x of the `anthropic` SDK gives each description its own parameter.

```python
# Schema as data
client.beta.messages.create(..., output_config={"format": {"type": "json_schema", "schema": Order.model_json_schema()}})

# Schema as type
client.beta.messages.parse(..., output_format=Order)
```

Data belongs under the `"format"` key of `output_config`. A type belongs in `output_format`, which is available on the `parse()`, `stream()` and `tool_runner()` helpers and on the non-beta `messages.count_tokens()`. Those helpers take nothing but a type in that position.

The 0.x releases drew this line less strictly, and 1.x tightened it in two ways. Three helpers lost the dict form but kept the parameter: `messages.stream()`, `messages.count_tokens()` and `beta.messages.stream()` used to accept a dict and now raise `TypeError` for a dict or TypedDict. Three other places lost the parameter altogether: `beta.messages.create()`, `beta.messages.count_tokens()` and the params of a batch request. The beta token counter never took a type, so once the dict form was removed it had no use for `output_format`. All six receive a raw schema through `output_config={"format": {...}}`.

For someone upgrading from 0.x, the parameter name alone therefore says little, and the value on the right of the equals sign settles the edit. A dict literal like `{"type": "json_schema", ...}` moves to `output_config`. A class name like `Order` stays untouched.